**Two Claude Code skill files compared: scaffold-component and safe-refactor**

Delba de Oliveira's July 22, 2026 article on verification loops includes two example skills that attach a check to existing work by different means. A skill here is a markdown file of instructions under `.claude/skills/`.

| | scaffold-component | safe-refactor |
|---|---|---|
| File | `.claude/skills/scaffold-component/SKILL.md` | `.claude/skills/safe-refactor/SKILL.md` |
| Pattern | Embedded: the check sits in the producing skill | Chained: a wrapper calls two skills in order |
| Check | eslint on the component file | `/verify-no-public-api-changes` |
| Suits | Skills you can edit | Skills you can't modify |

**scaffold-component** does production work itself. Its `allowed-tools` list is `[Read, Write, Edit, Bash, Glob]`, and it tells Claude to create three files under `src/components/<Name>/`. `<Name>.tsx` is a function component with a typed props interface and a default export. `<Name>.test.tsx` is a React Testing Library test asserting that the component mounts without throwing. `index.ts` re-exports the default and any named exports. Verification is the instruction appended at the end:

```
After creating the component file, run eslint on it and
address any errors before reporting completion.
```

**safe-refactor** is a custom wrapper. It invokes the original skill and then the verification skill, leaving the original unmodified:

```
# .claude/skills/safe-refactor/SKILL.md
Run /simplify on the current diff first.
When /simplify finishes, invoke /verify-no-public-api-changes.
```

An embedded check like the eslint line belongs to one specific workflow. When a check spans workflows, de Oliveira advises against embedding it and recommends a standalone skill, one invoked deliberately, so that it is available from any context.